**We created our own skill through the Skills API. I assumed I'd refer to it by name in my Managed Agents agent, the way `xlsx` works. Is that right?**

Reference by name applies to Anthropic's pre-built skills. A custom skill in Claude Managed Agents is identified by its skill ID from the Skills API, a value like `"skill_abc123"`. Add an entry to the agent's `skills` array with `type` set to `"custom"` and that ID in `skill_id`. In TypeScript, inside the object passed to the beta method `client.beta.agents.create()`:

```ts
skills: [
  { type: "custom", skill_id: "skill_abc123" },
],
```

Both kinds of skill use the same `skill_id` field, and `type` tells them apart: `"custom"` goes with a Skills API ID, while `"anthropic"` goes with a name such as `"xlsx"`.